**Someone told me not to use my distro's Qt5 with the Zoom Video SDK on Linux and to copy libraries out of the SDK package instead. Is that right?**

Yes. The video-sdk/linux skill of the Zoom plugin, in Anthropic's knowledge-work-plugins repository, says the Zoom Video SDK for Linux requires the specific Qt5 versions bundled with it, not the system Qt5. Copy them from `samples/qt_libs/`, then create symlinks inside `lib/zoom_video_sdk`:

```bash
# Copy from SDK package
cp -r samples/qt_libs/Qt/lib/* lib/zoom_video_sdk/

# Create symlinks
cd lib/zoom_video_sdk
for lib in libQt5*.so.5; do ln -sf $lib ${lib%.5}; done
```

The loop links each `libQt5*.so.5` file to the same name without the trailing `.5`.